An agent that should improve over time needs somewhere to keep what it saves. In the Agent SDK workshop breakouts (`anthropics/agent-sdk-workshop`, Python), that place is `memory_store.json`, a file written by the tool category that contains `save_memory` and `list_memories`. That category of pre-built tools is called `memory`, and a breakout gets both tools by naming it in the `TOOL_CATEGORIES` list of `config.py`.

```python
TOOL_CATEGORIES = ["memory"]
```